# Meeting minutes: contract analysis project, platform sync

**Item 1: reviewing several hundred contracts.** Priya proposed dynamic workflows, which Claude Managed Agents released in beta on October 9, 2026 for work with many pieces. The agent writes a workflow, meaning a program that runs many agents in phases and combines their results, and the server executes it in the background as a workflow run. Agreed. Priya will send the `managed-agents-2026-04-01` beta header and set the agent's `multiagent` field:

```json
{"type": "multiagent_20261001", "workflows": {"type": "enabled"}}
```

She will state in the system prompt when the agent should start a run. The progress page will listen for `workflow_run.*` events on the session's event stream.

**Item 2: downloading contracts from the vendor portal.** Marcus has browser automation in Python. Python SDK 1.12.0 and TypeScript SDK 0.132.0 added beta classes for the browser use tool and the computer use tool on October 7, 2026. He will subclass the browser class and write one method per tool. The SDK runs the tool loop, the URL and file policies he sets for the browser, and his approval callback.

**Item 3: the interactive question panel.** It uses fast mode on Claude Opus 5.5. Dana reported that this left research preview on October 15, 2026, so no access request is needed and the `fast-mode-2026-02-01` header is no longer required. Requests that still send it keep working, so removal is not urgent. The older panel on Claude Opus 4.8 keeps the header, because fast mode for Claude Opus 4.8 and Claude Opus 5 remained in research preview.